**Repository skills in Claude Tag**

Repository skills are the skills kept in a GitHub repository's `.claude/skills/` directory. In Claude Tag, they load when Claude clones that granted repository into a session, and they apply only in sessions that have the repository. A session working on a different repository, or on none, doesn't get them. When a skill should reach every channel under a scope, `.claude/skills/` in a project repository is the wrong place to rely on; add the skill through a skills repository instead.